Check who manages the offering before picking a Google Cloud client in the Anthropic Python SDK. The class with "GoogleCloud" in its name, `AnthropicGoogleCloud` (beta), belongs to Claude Models on Google Cloud (Anthropic managed). For Claude Models on Google Cloud (Google managed), the right class is `AnthropicVertex`, and its extra dependencies are added with `pip install "anthropic[vertex]"`.

```python
# Google managed
from anthropic import AnthropicVertex

# Anthropic managed
from anthropic import AnthropicGoogleCloud
```